To limit who can dismiss a review on a pull request, a team uses GitHub's branch rules; in a classic branch protection rule, the relevant setting is **Restrict who can dismiss pull request reviews**. Teams that run PR Steward, the pull request agent, in an Anthropic-hosted environment rely on such rules because review dismissal is a request that Anthropic's service allows from a PR Steward session.